**A reply that seems to wait its turn**

While one of her Claude Code sessions was busy migrating database tables, Fatima opened `claude agents` and sent it a reply, followed by a slash command. The command did not run straight away, and she wondered whether it had been lost.

It had not. Claude Code 2.1.287 (October 1, 2026) changed replies from `claude agents` to arrive as queued messages. Slash commands sent while a turn is running also changed in that release: they began to run when the turn ends. Fatima therefore has no reason to send her command a second time, because it runs once the migration turn finishes.

There is one exception. `/stop` is not held until the end of the turn, so it is the command she sends from `claude agents` when the running work should not continue.